A bookkeeper who helps her parents with their finances likes to read the full list of what an add-on can do before recommending it. Her father has an account with Daffy, a donor-advised fund, and has asked whether connecting it to Claude is worthwhile.

The Claude marketplace listing for the Daffy MCP plugin names eight tools:

```
cancel_donation
get_charity
get_fund_balance
get_portfolio
get_statement_csv
list_contributions
list_donations
search_charities
```

Four of the names begin with `get_`, covering a charity, the fund balance, the portfolio and a CSV statement. Two begin with `list_`, for contributions and for donations. The remaining two are `search_charities` and `cancel_donation`. The bookkeeper can set these beside the uses that the listing describes for Daffy MCP: checking where the fund stands, seeing giving history, and finding a charity.